Claude Tag's GitHub page, opened from the **Claude's connectors** tab under **Claude's access** by selecting **GitHub**, lets an Owner or Claude Tag admin set a repository to **Read-only** for a place (all of Slack, a workspace, or a channel). In the place's **Access** column, select the repository, choose **Read-only** in the menu beside it, and click **Save changes**. A repository already picked there needs two saves: clear it and click **Save changes**, then select it again with **Read-only** and save once more.